**I assumed that hooking Salesloft up to Claude would let each rep see everybody's data. Is that how it works?**

Not according to the integration's listing on the Claude marketplace, which states the opposite. Its wording is: "Secured with OAuth 2.0 and role-scoped permissions so you only see your own data." Two mechanisms are named there. OAuth 2.0 is the authorization standard that secures the connection, and role-scoped permissions are permissions limited by a user's role. The stated outcome is that a person asking Claude about Salesloft deals, accounts, contacts, conversations or pipeline status sees only their own data.